**Q: I thought Anthropic downloaded our key set on each federated login, so we swap signing keys in one step. Anything wrong with that?**

The assumption is mistaken. In the `discovery` and `explicit_url` modes of Workload Identity Federation (WIF), Anthropic caches the JWKS, your issuer's published public keys. After a new signing key appears, exchanges of tokens signed with it might fail with a signature error for up to 1 minute while the cache refreshes. Split the swap into stages instead. Publish the new key in the JWKS at least 15 minutes before your identity provider starts signing with it, and leave the replaced key in the JWKS until the tokens that it signed have expired.